**The REST API webinars reference in the Zoom plugin**

`skills/rest-api/references/webinars.md` is a reference file in the Zoom plugin, a partner-built Claude plugin kept under `partner-built/zoom-plugin` in the anthropics/knowledge-work-plugins GitHub repository. It belongs to the plugin's rest-api skill and is titled "REST API - Webinars". The file covers the Zoom endpoints for creating and managing webinars programmatically: creating, getting, updating and deleting a webinar, and listing and adding registrants. It also gives the webinar type values and the required scopes.